On Claude in Microsoft Foundry, fast mode for Claude Fable 5.2 comes from the deployment, `claude-fable-5-2-fast`, with no request setting involved. Elsewhere, a migration starts by checking whether fast mode is listed for the model on the platform or hosting option in use. If it is, Messages API requests keep their fast mode setting and cost is measured again at fast mode prices. If it isn't, or the workload is in Claude Managed Agents, the setting comes out. That setting is `speed: "fast"`.